`partner-built/zoom-plugin/skills/meeting-sdk/linux/linux.md` is a guide titled "Zoom Meeting SDK (Linux)" in the anthropics/knowledge-work-plugins GitHub repository. It belongs to the Zoom plugin, a partner-built Claude plugin for planning, building and debugging Zoom integrations. The guide explains how to embed Zoom meeting capabilities into Linux applications, with two uses in view: headless meeting bots and server-side integrations. It covers prerequisites, a quick start, the core workflow and C++ code examples.